**Why allowing a host in Claude Tag can stop some HTTP methods**

Only three HTTP methods, `GET`, `HEAD` and `OPTIONS`, are covered by default when a Claude Tag Bundle allows a named host. Any other method that was permitted solely by the environment is stopped once that allow exists. Blocks carry a caveat of their own: another Bundle that is attached nearer to the Slack channel is able to override one. Both behaviors belong to Bundle Domains, the allow and block rules that the beta API adds with this request:

```
POST /v1/organizations/claude_tag/bundles/{bundle_id}/domains
```